**Why a resumed session didn't return to its saved model**

On Microsoft Foundry, Amazon Bedrock or Google Cloud's Agent Platform, a reopened Claude Code session doesn't keep its saved model, because those providers use their own deployment IDs in place of Anthropic model IDs. The same happens after the saved model is retired, after `availableModels` excludes it, or when an alias variable like `ANTHROPIC_DEFAULT_OPUS_MODEL` is set. `ANTHROPIC_DEFAULT_MODEL` has this effect only when its own conditions are met. In each case, `--resume` and `--continue` use the model priority order, which ranks `--model`, then `ANTHROPIC_MODEL`, then the `model` setting.